**Q: I've run plenty of diligence processes. Beyond the lists, what working guidance does Anthropic's dd-checklist skill give Claude?**

Four notes close out the `dd-checklist` skill in the private-equity plugin of anthropics/financial-services. First, it tells Claude to prioritize P0 items (P0 is a priority label in the skill's tracking table) that are gating to the LOI (letter of intent) or to close. Second, Claude is to flag items where the seller is slow to respond, since slowness "may indicate issues".

Third, the contents of the data room should be cross-referenced against the checklist to identify gaps. Fourth, the checklist should be updated as diligence progresses, because in the skill's words "it's a living document".